A finance student on a summer placement is handed a company preview and asked to reproduce its profitability and growth percentages in a spreadsheet. He needs to know exactly what was divided by what. The report came from the earnings-preview-single skill in the S&P Global plugin (Anthropic's financial-services repository), which fixes the formulas in its Phase 6. Gross margin % is `gross_profit / revenue`, and operating margin % is `operating_income / revenue`, each calculated per quarter. Year-over-year (y/y) revenue growth % is the current quarter's revenue minus the year-ago quarter's revenue, divided by the year-ago quarter's revenue. The skill collects only raw values earlier and leaves these calculations to Phase 6, where it works from saved files. Its sample rows in `calculations.csv` show two of the formulas:

```
D,gross_margin_Q3_2025,32.5%,gross_profit/revenue,"gross_profit=1238100000,revenue=3810000000"
D,revenue_yoy_Q3_2025,+9.3%,(Q3_2025-Q3_2024)/Q3_2024,"Q3_2025=3810000000,Q3_2024=3486000000"
```